Six phrases are listed as triggers for one skill in the Zoom plugin of the anthropics/knowledge-work-plugins repository: "react native video sdk", "zoom react native video sdk", "@zoom/react-native-videosdk", "custom video react native", "react native session join" and "zoom videosdk react native". They belong to zoom-video-sdk-react-native, the skill for custom React Native video sessions on Zoom Video SDK, whose metadata also carries the setting `user-invocable: false`.